**Clicked Create key in the Claude Console and got a list of ways to connect instead of a form. None of them is what I want. Did I land on the wrong screen?**

You're in the right place. When you create a Developer API key (the secret your code uses to call the Claude API), the **Create key** dialog may first offer other ways to connect. Click **Somewhere else** to continue. You then name the key and choose three settings:

- **Expires:** how long the key lasts, which can't be changed later.
- **Linked account:** who the key acts as.
- **Scope:** the workspace the key works in.

After that, the Console shows the full key a single time, so copy it right away.